Claude Cowork will offer to launch a Claude Code session when it detects a coding task, according to Anthropic's Claude Cowork Product Guide. The behavior is described as an offer, and the condition for it is that Claude Cowork recognizes the task as coding. The guide mentions this alongside its advice that production code across a repo should be handed off to Claude Code.